**Q: I assumed Canva would throw an error if I put a URL or file path into an autofill image field by mistake. Can I rely on that to catch bad input?**

You can't, according to the gotchas file of the canva-creator skill in Anthropic's small-business plugin. When a Canva autofill image field receives an empty string, a file path, a URL, or a stale or invalid `asset_id`, Canva does not return an error. It silently renders the template's default placeholder graphic, such as a generic landscape with clouds and hills. The design looks finished, but the hero image is stock art rather than the owner's product photo. For that reason the skill has Claude verify that every image field holds a confirmed `asset.id` from a completed upload before calling `POST /autofills`.